A recruiting assistant receives one response in which Claude starts a slow resume-scoring job, while a lookup through the MCP connector has no result yet. An earlier scheduling job has just finished too. The developer isn't sure what can be sent together.

The response's `stop_reason` is `tool_use`, and it holds an unfinished `mcp_tool_use` block; a `server_tool_use` block works the same way. With async tools in the Claude Messages API, the app answers the response's `tool_use` blocks in one `user` message, as usual. The first result for the scoring job can be a running result, marking the call as still in progress. The scheduling job's late result, delivered after its first one, can share that message.

The app doesn't hold a wait call in this case. While the MCP call is unfinished, the `user` message contains only `tool_result` blocks.